**Self-test: artifacts in the Claude API hill-climbing report**

These questions cover the report produced by `/claude-api hillclimb`, the workflow that improves a Claude app in rounds against a fixed eval. They concern the full viewer, the report version that renders artifacts.

**1. A case gives the model a PDF. What does the runner write, and where?**
It extends that case's row in `results.jsonl`:

```json
"attachments": [{"kind":"pdf","ref":"baseline/inputs/case_3.pdf","alt":"source doc"}]
```

The type goes in `kind`, the location in `ref` and a description in `alt`.

**2. How does that PDF look to a reviewer, and how does an `html` attachment differ?**
The PDF opens in the browser's own native viewer. HTML appears in an iframe that is sandboxed and can be scrolled. Both come with a Hide/Show toggle.

**3. An assistant reply contains a fenced block tagged `json`, and the turn has no attachments. How much runner code makes it renderable?**
None. Fenced `html`, `svg` and `json` blocks in an assistant turn's `content` receive a "> Render" toggle automatically.

**4. The runner now adds `attachments` to that same turn. What changes?**
The toggle on the turn's fenced blocks is suppressed, because each artifact gets one slot. The output should be attached once, with the reply text left as plain source.

**5. A flow needs a display that the prebuilt viewer lacks. What is the route, and what is the catch?**
Edit `ArtifactView` in `report/frontend/atoms.jsx`, then rebuild with `frontend/scripts/build.sh`. The catch is that the claude-api skill is extracted without those frontend sources.